**From a developer who shares a terminal between projects:** I thought `.env` was the only thing Compose reads for self-hosted Claude Managed Agents. Do exported variables matter when I redeploy the old release?

**Answer:** They matter in two ways. Compose passes `ANTHROPIC_BASE_URL`, `ANTHROPIC_API_KEY` and `ANTHROPIC_AUTH_TOKEN` from your terminal to the server, which uses them for model calls. A terminal value of `CMA_SANDBOX_WORKSPACE_KEEP` also overrides the `0` in `.env` that turns off idle cleanup, the feature that deletes idle sessions' `/workspace` files. Clear all four before the redeploy, in the terminal where you run Compose commands:

```bash
unset ANTHROPIC_BASE_URL ANTHROPIC_API_KEY ANTHROPIC_AUTH_TOKEN
unset CMA_SANDBOX_WORKSPACE_KEEP
```